**CDN and npm distribution of the Zoom Cobrowse SDK**

The Zoom Cobrowse SDK is distributed in two ways. CDN fits most use cases: the agent side is a Zoom-hosted iframe, and the PIN that links agent and customer is generated automatically, so BYOP is not needed. npm is meant for a custom agent UI with full control, built as a custom npm integration, and it requires BYOP (Bring Your Own PIN) mode. The `zoom-cobrowse-sdk` skill in the partner-built Zoom plugin (anthropics/knowledge-work-plugins) lays out this comparison.